**Ten-character PINs and one session per browser**

A PIN code, which an agent enters to connect to a customer's co-browsing session, can be no longer than 10 characters in the Zoom Cobrowse SDK; the error associated with that limit is 1008, `SESSION_PIN_INVALID_FORMAT`. Each browser can also run only 1 active session at a time, and exceeding that gives error 1004, `SESSION_COUNT_LIMIT`. These figures are the ones stated by the `zoom-cobrowse-sdk` skill of the Zoom plugin for Claude, kept in the anthropics/knowledge-work-plugins repository.